An MCP server being evaluated can be reached in three ways: as a local process over `stdio`, over Server-Sent Events (`sse`), or over Streamable HTTP (`http`). The last two require the server to be started separately before the evaluation runs. In the mcp-builder skill's `evaluation.py` script, from Anthropic's anthropics/skills repository, `stdio` is the default, and the choice among the three is made with `-t`/`--transport`.

```bash
python scripts/evaluation.py \
  -t sse \
  -u https://example.com/mcp \
  -H "Authorization: Bearer token123" \
  -H "X-Custom-Header: value" \
  evaluation.xml
```